When a task on a user's computer failed partway, after Claude had already posted a message, retrying it risked posting that message twice. Claude Desktop addressed this on 2026-12-29 in v20.10192.0, where pressing Try again after an error or crash instructed Claude not to redo finished work. A related improvement covered timeouts: the output that a command in a task had printed before it ran out of time became visible to Claude.